# Code Review: A Skill Upload Script for Microsoft Foundry

A teammate submitted this bash script to create a Skill through Microsoft Foundry. The commit message says that Skills will be tracked by their `display_name` and that returned IDs will be stored in a fixed-width column.

```bash
curl https://$ANTHROPIC_FOUNDRY_RESOURCE.services.ai.azure.com/anthropic/v1/skills \
    -H 'Content-Type: application/json' \
    -H 'anthropic-version: 2026-10-21' \
    -H "Authorization: Bearer $ANTHROPIC_FOUNDRY_API_KEY" \
    -F 'files=@/path/to/file'
```

**Authentication.** The URL and version header are right. The Create Skill request on Microsoft Foundry authenticates with an `api-key` header, so replace the `Authorization: Bearer` line.

**Body format.** Create Skill (`POST /v1/skills`) takes form-data. Change the content type to `multipart/form-data`, and name the upload parameter `files[]`, with the brackets.

**Upload contents.** Please confirm that every uploaded file shares one top-level directory and that SKILL.md is at the root of it. The endpoint requires both.

**Tracking by name.** `display_name` is a single-line, human-readable label of up to 255 characters, and it is not unique, so two Skills can carry the same one. It is optional on creation. When it is left out, as here, the API derives it from the `name` in the SKILL.md frontmatter, which means the field is always filled. Track Skills by `id`, the unique identifier.

**Storing IDs.** An ID such as `skill_01JAbcdefghijklmnopqrstuvw` should not set the column width, because the format and length of Skill IDs may change over time.

The corrected request, with an explicit label added:

```bash
curl https://$ANTHROPIC_FOUNDRY_RESOURCE.services.ai.azure.com/anthropic/v1/skills \
    -H 'Content-Type: multipart/form-data' \
    -H 'anthropic-version: 2026-10-21' \
    -H "api-key: $ANTHROPIC_FOUNDRY_API_KEY" \
    -F 'files[]=@/path/to/file' \
    -F 'display_name=Release notes'
```